Asking too much of a person who wants their data makes the request process an obstacle, and that looks bad to regulators. Asking too little could put one individual's personal data in the hands of a fraudster posing as them. Because both errors carry a cost, identity checks on a Data Subject Access Request should scale with the risk involved. That guidance comes from the identity verification step of `dsar-response`, a skill in the privacy-legal plugin of Anthropic's claude-for-legal repository.